**Zoom WebSocket stuck in a reconnect loop. Fixes?**

The WebSockets troubleshooting guide in the partner-built Zoom plugin for Claude recommends three fixes for disconnects and reconnect loops.

First, refresh the access token proactively, before it runs out, and reconnect with the new token. The guide notes that tokens typically expire after about 1 hour.

Second, implement exponential backoff with jitter. This means waiting progressively longer between reconnection attempts and adding some randomness to each wait.

Third, keep only one active connection per subscription. Zoom WebSockets subscriptions have a single-connection limit, and a new connection may close the previous one.